**How to correct a bad memory without overwriting another writer**

An agent in Claude Managed Agents can save something wrong to a memory store, the collection of text documents ("memories") that carries over between sessions. You can repair it from your own code with the host-side `client.beta.memory_stores.memories.*` methods, which are meant for this kind of correction as well as for review workflows and out-of-band seeding. The feature is a public beta (`agent-memory-2026-07-22`, a header the SDK adds for you). The steps use the Python SDK.

1. Read the memory by its `mem_...` ID. No `view` argument is needed, because `retrieve` defaults to `view="full"` and includes the text.

```python
mem = client.beta.memory_stores.memories.retrieve(memory_id, memory_store_id=store.id)
print(mem.content)
```

2. Write the fix with `update`, attaching a `precondition` that carries the hash you just read. `content_sha256` is the one precondition type the API supports.

```python
client.beta.memory_stores.memories.update(
    mem.id,
    memory_store_id=store.id,
    content="CORRECTED: Always use 2-space indentation.",
    precondition={"type": "content_sha256", "content_sha256": mem.content_sha256},
)
```

3. Handle a mismatch. If the stored content changed between steps 1 and 2, the hash no longer matches and the request fails with `409` and `memory_precondition_failed_error`. Go back to step 1, check what the memory says now, and retry with the fresh hash.

This pattern is called optimistic concurrency: the write is conditional on the content being what you last saw, so a concurrent writer's change is not clobbered by your read-modify-write cycle.